An office manager at a small landscaping firm wants to know exactly what comes with a paperwork add-on, and where it connects, before she adds it to Claude.

For the Basic Docs plugin, the Claude marketplace listing spells this out under "What's included." There is one connection, named Basicdocs, which connects to mcp.basicdocs.app. Six named components come with it:

- basicdocs-digital-nomad-visa, for a remote worker's digital nomad visa
- basicdocs-documents, for invoices, résumés and similar documents
- basicdocs-forms, for government forms filled out from the chat
- basicdocs-freelancer-us, for IRS forms for freelancers or contractors paid by US clients
- basicdocs-merge-pdf, for joining PDFs
- basicdocs-moving, for the first steps after a move

With that list, she can match the firm's paperwork to the component that covers it.